**Q: Streaming, `fallbacks`, async tools: do any of these work inside a Claude Message Batch?**

None of those three. The Message Batches API supports nearly everything in the Messages API, including most beta features, but these parameters are not supported:

- `stream`
- `speed`
- `fallbacks`
- `server_timeout_minutes`
- `max_tokens: 0`

Async tools aren't available in batches either. The last list item refers to the value zero specifically; `max_tokens` with an ordinary value such as 1024 is part of a normal batch request. If you reuse request bodies from synchronous Messages calls, strip out the unsupported parameters before you submit them in a batch.